**Need a cheat sheet: Terraform types for Claude Managed Agents on Amazon Bedrock, what destroy does, what's protected.**

The Anthropic Terraform provider has three Bedrock-specific resources. Each comes with data sources and calls a beta API:

| Resource | `terraform destroy` |
| --- | --- |
| `anthropic_beta_bedrock_agent` | Archives the agent permanently |
| `anthropic_beta_bedrock_memory_store` | Deletes the memory store |
| `anthropic_beta_bedrock_memory` | Deletes the memory |

Agents and memory stores have deletion protection. While `deletion_protection` is on, which is the default, the provider stops with an error instead of destroying or replacing them. One argument means something different on this platform: `workspace_id` in the provider block names an Amazon Bedrock project.